Routing accuracy measures how often support tickets are assigned to the appropriate team or individual on the first try. It is typically expressed as correctly routed tickets as a percentage of total tickets. Industry benchmarks often aim for 90–95 percent, though the figure can vary with the complexity of the support structure. The metric can serve a Claude-based ticket routing system as well as one that uses no large language model.